Priya maintains an internal assistant for a logistics company. Each time a team asks her to hook it up to another system, whether the shipment database, a shared folder or a search engine, she writes a new piece of glue code with its own conventions. She wants one agreed way of making these connections.

The Model Context Protocol (MCP) fits this need. MCP is an open-source standard for connecting AI applications to external systems. It is supported across a wide range of clients and servers, including Claude, ChatGPT, Visual Studio Code and Cursor. Priya would use its two building blocks. An MCP server exposes data and tools, so each logistics system gets a server. An MCP client is an application that connects to MCP servers, so her assistant takes that role and reaches every system through the same standard.